**Half-finished switch to the longer cache lifetime**

An agent's side-tasks start running past 5 minutes between cache reads, so its developer raises the lifetime on the request-level automatic caching field and forgets the explicit marker in `system`. The Claude API prompt now looks like this:

```json
"cache_control": {"type": "ephemeral", "ttl": "1h"},
"system": [
  {"type": "text", "text": "<static prefix>", "cache_control": {"type": "ephemeral"}}
]
```

The system marker still defaults to 5 minutes and precedes the 1-hour tail entry, which violates the longer-TTL-first ordering rule. The missing piece is `ttl: "1h"` on the explicit marker too.